An agent that you archived last week can show up unarchived after you restore an older database backup of self-hosted Claude Managed Agents. That is expected: a restore puts agents back as they were at backup time, and it does the same for environments, vault credentials, and sessions. Bringing them up to date is your job. Point a client at the old server before the sandboxes start, then make every post-backup change a second time, which is the restore step called redoing later changes.